SEP-2567, titled "Sessionless MCP via Explicit State Handles", is a Final, Standards Track proposal for the Model Context Protocol (MCP), created on 2026-03-11. One of its arguments against protocol sessions concerns cardinality, meaning how many instances of a piece of state can exist. State that a server scopes to the session exists exactly once per session. A model therefore gets one cart, one browser, or one of whatever else the server ties to the session. Having two is impossible, and so is having none.